# Annotated code: waiting out a Compliance API 429 in TypeScript

The Compliance API allows 600 requests per minute for each parent organization, counted across all of its keys and every `/v1/compliance/*` endpoint. An exhausted budget looks like this:

```http
HTTP/1.1 429 Too Many Requests
date: Tue, 21 Apr 2026 14:38:02 GMT
retry-after: 25
anthropic-ratelimit-requests-limit: 600
anthropic-ratelimit-requests-remaining: 0
anthropic-ratelimit-requests-reset: 2026-04-21T14:38:25Z
```

The reset timestamp is 23 seconds away, yet `retry-after` says 25. That header might include a small safety margin, and it is the one to obey.

```typescript
async function sendWithRetry(send: () => Promise<Response>): Promise<Response> {
  let backoff = 1;
  while (true) {
    const res = await send();
    if (res.status !== 429) return res;
    const header = res.headers.get("retry-after");
    let seconds: number;
    if (header !== null) {
      seconds = Number(header);
    } else {
      seconds = backoff;
      backoff = Math.min(backoff * 2, 60);
    }
    await new Promise((resolve) => setTimeout(resolve, seconds * 1000));
  }
}
```

**The fallback.** An intermediary can strip `retry-after`. The `else` branch then waits 1 second and doubles the delay up to 60.

**The cursor.** `send` repeats the identical request. A 429 delivers no data, so the pagination cursor from the last successful page is still the right one and must not move.

**What the helper omits.** It reacts only after a refusal. Once a key authenticates, responses report the per-minute budget, the amount left in the window, and the RFC 3339 reset time in the three `anthropic-ratelimit-requests-*` headers, which lets a client slow down early. Security posture and the remote session list with `order_by=updated_at` can report their own limit there instead. The helper also trusts `retry-after` fully, but the remote session endpoints' second budget always sends `1`, a minimum wait, so back off exponentially there if the 429 repeats.